Teams that want to query logs, look into security insights, search alerts or manage operational dashboards by asking in natural language can do so through Claude when their data lives in Sumo Logic. The connection between Claude and that environment comes from the Sumo Logic plugin, which appears in the Claude marketplace with an "Add to Claude" option.